**How the compliance activities example authenticates**

Bearer-token authentication is what the example call to Anthropic's Compliance API activity feed uses. The request to `GET /v1/compliance/activities` includes an `Authorization` header made of the word `Bearer` followed by the compliance API key. In curl the header is written like this:

```bash
-H "Authorization: Bearer $ANTHROPIC_COMPLIANCE_API_KEY"
```

The key isn't typed into the command; it is read from the environment variable `ANTHROPIC_COMPLIANCE_API_KEY`.